`items.traces.max_content_bytes` is a read-only Number in the Anthropic Terraform provider's `anthropic_beta_telemetry_destinations` data source. It gives the most bytes of content that one span exported to a telemetry destination can contain. The value is `null` if only the API's maximum applies. Content means model prompts and responses, and tool inputs and outputs. When content is longer than the limit, the API shortens it to this size before it delivers the span.